**Q: The SHA-256 of my saved ZDR eligibility CSV doesn't match, though the size does. Close enough?**

Don't use that file. Anthropic's zero data retention (ZDR) eligibility list file must match both the `size_bytes` and the `sha256` values that the Claude API reports for its version. If either one differs, download the whole file again. In the Python SDK, pass the version's `id` to this beta method:

```python
client = anthropic.Anthropic()

file = client.beta.user_profiles.eligibility_lists.download(
    "elst_011CZkZEw1jJdr7oATSiWoB2"
)

file.write_to_file("eligibility_list.csv")
```

Check the size and hash again on the new copy. Pace any retries, too: an organization can download up to five times a minute. Past that limit, the request returns a 429 error, and you should wait 60 seconds.